"all content must be type `text` if `is_error` is true" is a 400 error that the Claude Messages API returns for a failed tool result holding a non-text block, such as an image. A `tool_result` counts as failed here if it has `is_error: true` or `status: "failed"`, the failure value of the async tools `status` field. The fix is to send only text in the result's `content`.

```json
{
  "type": "tool_result",
  "tool_use_id": "toolu_example",
  "status": "failed",
  "content": "Rendering failed on page 3."
}
```